Tines 3B, a Claude-powered enterprise AI platform, gives IT and Security teams centralized oversight, according to its listing on the Claude Marketplace. The oversight covers four things: credentials, execution, usage and costs. The listing states that Tines 3B provides this view without limiting who in the organization can build.